**Q: Does the "Review code" button in Claude Code on desktop only work after I've pushed and opened a pull request?**

It works before that. The "Review code" button, announced by Anthropic on February 20, 2026, has Claude examine your local diffs, meaning the changes that are still on your machine. Claude leaves comments inline in the desktop diff view, where it highlights bugs, makes suggestions and spots potential issues. Anthropic describes it as a second set of eyes that catches obvious issues before anything leaves your machine. Once the comments are there, you can ask Claude to address them and make the changes.